**Friday's review finds nothing from Tuesday**

For a weekly reliability review, a developer at a marina-management software firm planned to read back through the week's failed prompt checks in claude.ai. On Friday the list was blank. The firm runs Inference hooks on Claude Enterprise, where an AI security server allows or denies prompts, and **Recent errors** on the settings page isn't a history. It holds the latest 10 failures only, and it empties once an hour has passed since the last failure.

Read it during an incident or within that hour. Each entry shows when the failure occurred, the error type and a category: `webhook_error` for the endpoint or the connection to it, `relay_error` for a failure inside Anthropic's systems. An entry never contains request content or the endpoint URL, so it can't reveal which prompt was involved.